**How to assemble page 1 of an earnings update with the earnings-analysis skill's template**

The earnings-analysis skill in Anthropic's anthropics/financial-services repository defines page 1 of its earnings update report, the Earnings Summary, as four parts running from top to bottom.

1. Start with the header. It identifies the company, ticker, quarter and year, shows today's date, states the rating action with the rating, dates the share price, and presents the price target either as a change or as maintained.

```
[COMPANY NAME] ([TICKER])
[QUARTER] [YEAR] EARNINGS UPDATE

[Current Date]

Rating: [MAINTAIN/RAISE/LOWER] [RATING]
Price (as of [date]): $XX.XX
Price Target: [OLD → NEW if changed, or MAINTAIN $XXX]
```

2. Fill in the quick summary box. Label the quarter BEAT, INLINE or MISS. For revenue and adjusted EPS (earnings per share), enter the reported figure, the estimate, and the variance in dollars and in percent. Finish the box with three key takeaways, one sentence each, marked with ■.

3. Write 3-4 Investment Impact bullets. Each begins with ■ and a bold header, followed by a paragraph-length explanation. The template's examples address the results beat and what drove it, the year-over-year margin move in basis points (hundredths of a percentage point), whether guidance was raised, maintained or lowered and what that implies, and the rating with its price target.

4. Close with the Updated Financial Estimates table. Its columns are the old estimate, new estimate and change for one fiscal year, plus the new estimate for the next year. Its rows are revenue, revenue growth, gross margin, EBITDA, EBITDA margin, adjusted EPS and P/E. Show changes in growth and margins in basis points, and add the note that dates the old estimates to the prior report.